Rowan, Rocket Money's Claude-based financial agent, was built because the app's existing value still depended on people doing the work themselves. Many people who want to manage money well don't have the time, aptitude, or interest to sit in an app. Aaron Dignan, VP of Product & AI, said the most successful people have a financial expert looking after their accounts, and asked, "What would it mean to put that in everyone's pocket?" Chase Adams, VP of AI Engineering, said, "I don't want to make anyone open a dashboard or read a graph."